Audio chunks from Zoom RTMS can be at most 1000 milliseconds long, and their size has to be a multiple of 20 ms; in the `@zoom/rtms` SDK that size is the `duration` parameter. Whether the app gets one mixed stream or a separate stream for each participant depends on another field, `dataOpt`, where mixed is 1 and multi-streams is 2. The Zoom plugin's SDK Quickstart lists both among the options for `client.setAudioParams`, and its example uses `dataOpt: 2` with `duration: 20`.